A slide-deck builder has automated tests that pin the order of stream events when Claude sends deck markup to a custom tool. The team wants the markup to show up sooner but fears breaking every test and parser.

Setting `eager_input_streaming: true` on a Claude API tool leaves the event sequence alone:

```
content_block_start -> input_json_delta × N -> content_block_stop
```

Two things do change. The first is timing: the first fragment of input arrives immediately, and fragments are longer. The second is the validation guarantee: the API no longer buffers and validates the parameter. Tests on event order remain valid, while tests that assume valid input need revisiting.

One exception affects timing. On Claude Opus 5.6 and Claude Sonnet 5.6, a tool that also has `strict: true` is still checked, and its input can come all at once at the end.